**Anatomy of a Python MCP prompt function**

`format_document` illustrates the shape of a prompt function in a Python Model Context Protocol (MCP) server, where a prompt is an instruction template for clients. Its argument `doc_id` is declared with a `Field` description, the text is assembled with an f-string, and the function returns a list of messages.

```python
from mcp.server.fastmcp.prompts import base

@mcp.prompt(
    name="format",
    description="Rewrites the contents of the document in Markdown format."
)
def format_document(
    doc_id: str = Field(description="Id of the document to format")
) -> list[base.Message]:
    prompt = f"""
Your goal is to reformat a document to be written with markdown syntax.
The id of the document you need to reformat is:
<document_id>
{doc_id}
</document_id>
"""
    return [base.UserMessage(prompt)]
```